**Replacing an admin key that reads several organizations**

*Question:* We have an older Admin API key that reads all the organizations under our parent organization. I figured I'd make its replacement in claude.ai as usual. Will it have the same reach?

*Answer:* No, a key created in claude.ai is for your own organization only. A replacement that works across all organizations under the parent goes through Centralized Management. Those keys are created and deleted on the API keys page of admin.claude.com (https://admin.claude.com/api-keys), under **Identity and access**. The parent organization must be enrolled in Centralized Management and include a Claude Enterprise organization; otherwise, create a key in each organization. Existing cross-organization keys from claude.ai or the Claude Console keep their access, so you can test the new setup before deleting the old key.